# How to wire up Linked billing credentials and send a first request

This procedure prepares a Python back end for Linked billing (beta, Claude Platform OAuth), which bills Claude API requests to a customer's Claude organization. It finishes with a request that you pay for.

**Step 1: Write down both audiences.** Your identity provider's JWT goes to two recipients. Federation for the Claude API requires your federation rule's audience, which is `https://api.anthropic.com` when the rule leaves the field blank. `auth.claude.com` receives a JWT as the client assertion and requires exactly one audience: the **Expected audience** on your app's **Client authentication** tab.

**Step 2: Issue one JWT per audience.** With a blank-audience rule, the two values usually differ.

**Step 3: Put each JWT in its own file.** `ANTHROPIC_IDENTITY_TOKEN_FILE` names the federation JWT's file, which the SDK and CLI read. `CLIENT_ASSERTION_FILE` names the assertion's file:

```python
import os
from pathlib import Path

assertion_file = Path(os.environ["CLIENT_ASSERTION_FILE"])
client_assertion = assertion_file.read_text().strip()
```

**Step 4: Call the API as your operator service account.** With no `billing_policy`, you pay and no beta header is needed:

```python
import anthropic

client = anthropic.Anthropic()

message = client.messages.create(
    model="claude-opus-5-6",
    max_tokens=1024,
    messages=[{"role": "user", "content": "Hello, Claude"}],
    user_profile_id="uprof_01HV9Z",
)
```

**Step 5 (optional): State the payer.** To record the choice in the request body, switch to `client.beta.messages.create` and add both arguments below. Setting `bill_to` to `"self"` requires the beta header.

```python
betas=["user-profiles-billing-2026-10-01"],
billing_policy={"type": "billing_policy", "bill_to": "self"},
```

Steps 4 and 5 are refused with `linked_billing_required` if Anthropic has limited your organization to billing customers.